**Credential error codes and their statuses at a glance**

Errors raised by changes to a Bundle's credentials in the Claude Tag API (beta, Claude Enterprise only) map to statuses like this:

| Code | Status | Meaning |
|---|---|---|
| `credential_already_exists` | `409` | Another credential in the Bundle has the same `allowed_hosts` and `path_prefixes` |
| `credential_host_in_use` | `409` | A read-only credential in the Bundle covers one of your hosts |
| `create_outcome_unknown` | `503` | The API couldn't confirm that it added the credential |
| All other credential codes | `400` | Varies by code |

The code itself is in `error.details.error_code`.